Summary scores show that a case failed but not why, so explaining a stalled eval of a Claude-powered app means going into the transcripts. Each failure left in the train split (the cases examined during tuning, as opposed to the test cases behind the headline score) gets read until its cause is clear, with none skipped. In `/claude-api hillclimb` this job goes to a fresh analyzer subagent, and it operates under isolation identical to that of the regular per-round analysis step.